An automation engineer wants to send a follow-up question to her agent as soon as the first bit of text arrives, and wonders whether she can stop reading the first reply early. The Claude Cookbook vulnerability detection agent (April 22, 2026, Python Claude Agent SDK, `claude-opus-4-7`) reads each reply to the end first. `ClaudeSDKClient.receive_response()` returns a message stream that terminates after a `ResultMessage`, and the recipe drains it fully so that the second `query()` sees a clean stream:

```python
async with ClaudeSDKClient(options=options) as agent:
    await agent.query(first_prompt)
    async for msg in agent.receive_response():
        if isinstance(msg, ResultMessage) and msg.is_error:
            raise RuntimeError(msg.result)
    await agent.query(second_prompt)
    async for msg in agent.receive_response():
        print(msg)
```

In this sketch, `options` is her `ClaudeAgentOptions` and the prompts are plain strings. The first loop contains no `break`, so it runs through the closing `ResultMessage` before the follow-up is sent.